A fund manager who reads sell-side notes skips to two things: what lies behind the forecast, and what happens if events go better or worse. He asks how much depth a report drafted with Claude is supposed to give them. The initiating-coverage skill in Anthropic's financial-services repository sets lengths for both in Task 5 (Report Assembly). Projection Assumptions should run 2,000-3,000 words, with product-by-product and region-by-region detail. Scenario Analysis should run 1,500-2,000 words, with specific parameters for the Bull, Base and Bear cases, meaning the optimistic, central and pessimistic outcomes. The skill's word-count table marks these two sections as the critical ones. A paragraph that states a single overall growth rate would not meet the requirement.